**How should I open a research chat with Claude so I don't waste messages?**

I tend to start with something loose like "tell me about remote work" and narrow it down as we go. It works, but slowly.

**Answer:** Do the narrowing before you send anything. For research and analysis in the Claude apps, clearly define your research question and your focus areas at the start. In place of the loose prompt, state the exact question about remote work that you want answered and name the aspects that matter to you. Vague queries may require clarification, and those extra exchanges draw on your plan's message allocation. A defined question in the opening message cuts that back-and-forth.